After a call to `interrupt()`, or after a permission callback returns `PermissionResultDeny` with `interrupt=True`, a Python Agent SDK turn can stop early. The final `ResultMessage` marks an aborted turn with `"aborted_streaming"` or `"aborted_tools"`, while other endings use values such as `"completed"`, `"max_turns"` or `"api_error"`. All of these appear in `terminal_reason`. Expect `None` there for older CLI versions without the field, for local commands like `/usage` and `/voice`, and for error results synthesized after a fatal session failure.

```python
def was_aborted(message):  # message is a ResultMessage
    return message.terminal_reason in ("aborted_streaming", "aborted_tools")
```